Reviewing token counts, a platform engineer sees one helper consuming far more input than its peers. It pulls down a huge log each time, and nobody uses that log once the answer is found. Should it be absorbed into the main agent?

The answer key for the support-desk example in anthropics/single-agent-loop-kit, built around the made-up Tamberwick Home, handles this case with the `diagnostics` subagent and gives it the verdict `as-tool`, meaning the subagent is called as a tool. On every call it downloads a 900-line device log of about 50 KB. The synthetic traces show about 30,000 input tokens per call, against 1,000 to 3,000 for the other subagents, and nothing else needs the log afterwards.

The job also fits one bounded call: serial number in, fault and fix out.